**Q:** I figured Claude's fast mode would appear as a service tier in the usage report, so I've been filtering with `service_tiers[]`. Wrong place?

**A:** Fast mode has a dimension of its own, called `speed`. On the `/v1/organizations/usage_report/messages` endpoint, `group_by[]=speed` sets fast mode usage beside standard usage, and `speeds[]` filters to one of two valid values, `standard` or `fast`. To get only fast mode usage, per model and per day:

```bash
curl "https://api.anthropic.com/v1/organizations/usage_report/messages?\
starting_at=2026-02-01T00:00:00Z&\
ending_at=2026-02-08T00:00:00Z&\
speeds[]=fast&\
group_by[]=model&\
bucket_width=1d" \
  -H "anthropic-version: 2026-10-21" \
  -H "x-api-key: $ANTHROPIC_ADMIN_KEY"
```

You need an Admin API credential for a Claude Console organization. The Usage and Cost API is legacy, and new integrations should go to the beta Usage and Cost Analytics API.